An online marketplace has trained a small model that spots scam listings. The team also uses Claude to help sellers write product descriptions, and it is moving that workspace to Enterprise Frontier Safeguards (EFS), Anthropic's beta Zero Data Retention offering for eligible organizations. Since people at the marketplace will review Safety Cases under EFS, an engineer proposes plugging the scam detector into the EFS safety checks.

EFS doesn't allow that. Customers can't add their own classifiers, and the component that checks traffic is Anthropic's automated safety monitoring. These automated systems look for patterns of misuse across many requests. With EFS, they analyze data stored in the customer's cloud account.

The marketplace's role is on the review side: its team reviews any findings that the monitoring produces. The engineer should drop the classifier integration from the EFS project plan.